An evaluation suite for Agent Skills is a set of test queries that the Skill's author should be required to submit in an enterprise. Each Skill needs 3–5 representative queries. The set has to span three kinds of case: queries where the Skill should trigger, queries where it should not trigger, and ambiguous edge cases. To trigger means that the Skill activates when Claude handles the query.